**Where Anthropic announced brand consistency for Claude Design**

Keeping to one design system from project to project was the first change in an Anthropic announcement about Claude Design. The same announcement promised fluid work with Claude Code, editing done directly on the canvas, and connections to more outside tools. Users of the Claude desktop app were told that they could find the product in a new place, the sidebar. Anthropic published all of this under the title "Claude Design now stays on brand for daily work."